**My code already talks to the Claude Messages API without any extra headers. Now a tutorial on automatic conversation summarizing wants a dated string added. What is that string for?**

That string is a beta header. Beta headers give you access to experimental features and new model capabilities before they become part of the standard API. The automatic summarizing you read about is threshold compaction: the API condenses older context into a summary when input tokens reach a threshold you set. Because threshold compaction is still in beta, the Messages API requires a beta header for it, and the value is `compact-2026-01-12`. Send it on requests that include the `compact_20260112` edit in `context_management.edits`.